**What are the permission names for files called?**

*I maintain the in-house authorization service that our self-hosted Claude Managed Agents deployment uses. The platform team is enabling the Files API, and I need to know what to write rules against.*

Look for actions with the `file:` prefix. Two examples are `file:get` and `file:attach`, and they aren't meant as the complete list. A deployment that uses its own authorization service has to add rules for the `file:` actions, so plan that work alongside turning on the Files API, which is in preview on self-hosted servers.

As a reference point, role-based access gives administrators and the server API key every file. It limits the `developer` and `user` roles to their own uploads and the files of sessions that they can read.